Marta runs IT for a logistics company that has a Claude Enterprise organization. She keeps a hand-edited spreadsheet of the access groups her company has set up, and it keeps falling out of date. She wants a script that pulls the real list instead.

The List RBAC Groups endpoint of the Claude API does this. It belongs to the beta organization endpoints, and it returns the RBAC Groups that exist in the Claude Enterprise tenant. The method and path are:

```
GET /v1/organizations/rbac_groups
```

One condition applies. The RBAC Groups API is available to Claude Enterprise organizations only, so a colleague who manages an organization of any other kind cannot use it. Marta's company qualifies, so her script can send the `GET` request and rebuild the spreadsheet from each response.